**Which Inference hooks block fields are never `null`**

`type` on any block, `text` on a `text` block, and `content` and `is_error` on a `tool_result` block are the exceptions to nullability in Inference hooks content blocks. Other fields may be `null` when the value isn't known, although `tool_info` is omitted instead of nulled. An image shows the pattern: it arrives as an `attachment` block whose `file_name` and `text` are both `null`. AI security servers, which return allow or deny verdicts for Claude Enterprise organizations, should define their schemas to accept these nulls.